**Code review: saving a previewed reply (Python SDK, Claude Managed Agents beta)**

The change under review streams a session with event deltas, the incremental `event_delta` previews of agent output, and saves the joined text. `save_reply` is the application's own function.

```python
text = ""
with client.beta.sessions.events.stream(
    session.id, event_deltas=["agent.message", "tool_use"]
) as stream:
    for event in stream:
        match event.type:
            case "event_delta":
                text += event.delta.content.text
            case "session.status_idle":
                save_reply(text)
                break
```

**Comment 1: invalid value.** This call fails with a 400 naming `event_deltas`. The allowed values are just `agent.message` and `agent.thinking`. No other spelling would help, because tool use, tool results and MCP results are never previewed. Previews carry assistant text from the thread this connection reads.

**Comment 2: truncated saves.** Deltas are best effort. When the server is loaded it can stop sending them for an event, leaving an unbroken opening fragment and nothing after it. The code would store that fragment as the full reply. The buffered `agent.message` arrives complete regardless, so save that.

**Comment 3: late connection.** If this stream is opened after the model request has begun, it receives no deltas for that event, and `text` would lack the message entirely. Open the stream first, then send the `user.message` inside the `with` block.

Suggested revision:

```python
with client.beta.sessions.events.stream(
    session.id, event_deltas=["agent.message"]
) as stream:
    # send the user.message here, after the stream is open
    for event in stream:
        match event.type:
            case "event_delta":
                print(event.delta.content.text, end="")
            case "agent.message":
                save_reply("".join(
                    b.text for b in event.content if b.type == "text"
                ))
            case "session.status_idle":
                break
```